**How a request travels through an MCP tunnel in Claude Enterprise**

An MCP tunnel protects traffic between Anthropic and the tunnel stack that an organization runs in its own network. Two parts of that stack matter for the data path: the tunnel client, which opens an outbound connection, and the proxy, which decrypts requests and passes them to MCP servers.

When a member uses an MCP server from Claude, the data makes three hops.

1. From the member's app to Anthropic, tool arguments and results pass through Anthropic's content delivery network (CDN), as every other Claude request or response does.
2. From Anthropic to the proxy, the request crosses the CDN and arrives over the tunnel client's connection.
3. From the proxy to the MCP server, the decrypted request is forwarded along a route.

The tunnel's TLS session, which is the encryption from Anthropic to the proxy, covers the second hop and nothing else. On that hop, a system that merely forwards or logs traffic cannot see the MCP requests or the credentials inside them. This holds for the CDN too. A routing fault also cannot deliver a request to some other customer's proxy.

The first and third hops fall outside the session. On the first, the CDN can read tool arguments and results. It can also read a credential sent to Anthropic, such as an OAuth client secret or a token for an MCP server. On the third, an `http://` route carries the request unencrypted. Networks that need encryption past the proxy use `https://` routes, and those require a certificate authority (CA) setting in the proxy settings.